**Minting the identity token for MCP tunnel setup**

When requesting an OIDC JWT from the host's identity provider for a Claude Platform MCP tunnel (research preview, programmatic access), ask for the same audience that the federation rule specifies, because the two must match. The setup component, run with `docker compose run --rm setup`, also reads the rule's `fdrl_...` ID from `ANTHROPIC_FEDERATION_RULE_ID` and the organization from `ANTHROPIC_ORGANIZATION_ID`. The minted JWT itself goes into `ANTHROPIC_IDENTITY_TOKEN`.